**Q: I've been trimming prompts for weeks. A colleague says the model's wordy replies are the pricier part per token. True?**

Yes. On Claude Haiku 5.5, Claude Sonnet 5.5, Claude Opus 5.5, Claude Fable 5.2, and Claude Fable 5.1, output tokens cost five times as much as input tokens.

In an agent loop the effect compounds. Whatever the model writes on one turn is sent back as input on every later turn, so a long status update early in a run is billed once as output and then repeatedly as input.

Ask for shorter answers in your prompt, for example by specifying a one-line result. Lowering `max_tokens` won't do this job, because the model can't see that cap and truncated turns are still billed.